In a small or high-trust organization on Claude Enterprise, members may already check one another's work informally, so a formal review of skills and plugins would only slow them down. Such an organization can turn on all sharing and set Publishing to "Open", leaving no gate on how customizations spread and relying on colleagues instead of a procedure for vetting. That choice is the "Fully open" posture.